**Advice column: "Can I talk the Claude Managed Agents server into allowing my cleanup job?"**

*My agent cleans build directories, and I set its tools to the `auto` permission policy. One command went through in the morning, and a different command to the same tool was denied later. Can I make this predictable by telling the server what I want?*

The variation you saw is by design. Under `auto`, the server makes a decision for each call, not for each tool. It looks at that call's input and at the session's content up to that moment, so one tool can be allowed once and denied or paused on another occasion.

Stating your purpose does carry weight. Text in a `user.message` event, or in the description of a `user.define_outcome` event, counts as your intent and can lead the server to allow a call that it would otherwise deny. There is a limit: some calls are evaluated as high-risk whatever that text says.

A high-risk denial is final for that call. The tool does not run, and a `user.tool_confirmation` event sent to override the decision is rejected with a 400. Your session neither pauses nor ends; it keeps running.

One caution applies if other people can send requests through your application. End-user text that you relay in `user.message` or in a `user.define_outcome` description is read as your own intent too, so an untrusted person's words can get a call allowed. For any tool that such a user should not run without review, set `always_ask`, which holds each call until your client confirms it:

```json
{ "name": "bash", "permission_policy": { "type": "always_ask" } }
```

That entry belongs in the `configs` array of `agent_toolset_20260401`.